The owner of a small gym, Marcus, likes the idea of software handling his Instagram and TikTok advertising but worries it could start spending his money on a campaign he has never seen. Adspirer Social Ads, a paid social agent in the Claude marketplace for Meta Ads (Facebook and Instagram) and TikTok Ads, has full campaign read and write access, so it can plan, launch and autonomously run campaigns. Its listing addresses Marcus's worry directly: new campaigns start paused, and in its words "nothing goes live without you." The division of work it describes puts the user in charge of setting the strategy and approving the moves. Marcus would review a paused campaign before letting it run.